While learning to edit spreadsheets, Tomás liked to pop a tutorial video out into a small floating window and keep it in the corner of his screen as he worked in Claude Desktop. After an update in late November 2026, the video on the page would no longer pop out, and he wondered whether he had broken a setting.

Nothing was broken. The floating window is called picture-in-picture, and Claude Desktop v7.37095.0 (2026-11-24) removed picture-in-picture for videos in pages shown in the app. The removal included pages in the app's built-in browser. It was listed among the general changes of that release, so the missing pop-out on Tomás's computer was the intended behavior of that version.